Lena is tired of dragging files around by hand. Whenever she builds her language-school video app into a clean folder, she has to copy the video libraries and her settings file next to the program.

The Zoom plugin's Build Errors Guide, in Anthropic's knowledge-work-plugins repository, automates this for Zoom Video SDK for Windows projects with a Post-Build Event, a command that Visual Studio runs after the build. She enters two lines under Build Events → Post-Build Event → Command Line:

```cmd
xcopy /Y /D "$(SolutionDir)SDK\bin\*.*" "$(OutDir)"
xcopy /Y /D "$(ProjectDir)config.json" "$(OutDir)"
```

The first line copies the SDK binaries from `SDK\bin` to the output folder. When those DLLs are missing, the program stops with a message that `sdk.dll` was not found. The second line copies `config.json` from the project folder to the same place.